The maintainer of an open-source chatbot starter kit for Azure considers adding a "keep nothing" switch to the kit's config file, assuming anyone who deploys it could flip retention off.

On Claude in Microsoft Foundry, this is an arrangement that a customer requests. Legacy zero data retention (Legacy ZDR) is open to eligible customers only, on request, and subject to Anthropic's approval.

The model matters too. Covered Models, a group that includes Claude Opus 5.6, require 30-day data retention unless the customer qualifies to use them with zero data retention, and the account team is the place to ask. Azure subscriptions that already have Legacy ZDR have separate guidance for these models, titled Legacy zero data retention on Foundry. The kit's README can state these conditions in place of the switch.